**Worked example: one agent session across a token refresh**

A team runs an agent built on the Claude Agent SDK in a separate sandbox for each customer, and bills usage through Linked billing, part of the Claude Platform OAuth beta. Before building it, the team read section 4.1(b) of the Linked Billing Beta Terms and sent its questions to its Anthropic account team.

**Start.** The back end identifies the customer from the sandbox's pod identity and writes that customer's OAuth access token to `credentials/customer.json` in the sandbox's configuration directory. The refresh token remains on the back end.

```json
{
  "type": "oauth_token",
  "access_token": "sk-ant-oat01-...",
  "expires_at": 1793635200
}
```

The number in `expires_at` is the expiry time in Unix seconds. A `user_oauth` profile sits at `configs/customer.json` in the same directory. The agent launches with `ANTHROPIC_CONFIG_DIR` set to that directory and `ANTHROPIC_PROFILE` set to `customer`.

**Refresh.** An access token lasts at most 1 hour, and this session runs longer. Ahead of expiry, the back end refreshes the tokens and writes the new access token to the credentials file right away. The agent keeps running, because the SDK picks up the new token without a restart.

**Other clients.** The same credentials file in a configuration profile would serve an agent that uses Claude Code or the Anthropic SDK, since both can read the access token this way.